# How to update a Claude Code plugin from the shell

`claude plugin update <plugin>` moves an installed Claude Code plugin to the latest version its marketplace offers. The new version loads in your next session, or after `/reload-plugins` in a running one.

**1. Name the plugin.** A bare name works, and the command matches it against your installed plugins. If installed plugins from different marketplaces share that name, the command refuses the update and lists the qualified `plugin-name@marketplace-name` commands to run instead.

```bash
claude plugin update formatter
claude plugin update formatter@my-marketplace
```

**2. Decide whether to pass a scope.** With `--scope` omitted, Claude Code updates the most specific scope where the plugin is installed for your current project, checking local, project, user, then managed. Before v2.1.281 the default was `user`, so a plugin installed only at project or local scope failed with `Plugin "<name>" is not installed at scope user`. On those versions, name the scope yourself:

```bash
claude plugin update formatter --scope project
```

The value `managed` is also accepted here. It is the one scope that you can update but cannot install to.

**3. Read the result.** When nothing newer exists, the command prints `formatter is already at the latest version (1.0.0).` and exits `0`. A plugin at its latest version can still trigger work, because the command can retry an unfinished dependency install in the plugin's cached copy. A failed retry prints `Failed to update plugin "formatter@my-marketplace"` with the reason and exits `1`. Before v2.1.287, the command reported the latest version without retrying the install.